**Q: What kind of AI is Claude, technically?**

Claude is a large language model, usually abbreviated LLM. Large language models are the systems that Claude Academy uses to explain generative AI, meaning AI that creates new content instead of only analyzing what already exists. LLMs like Claude learn through pre-training and fine-tuning. They became possible through a combination of algorithmic breakthroughs such as the transformer architecture, vast training datasets, and powerful computing. For a walkthrough of how an LLM like Claude works, see the video in the "Generative AI fundamentals" lesson, part of the AI Fluency Framework Foundations course on Claude Academy.